**Q: Is the async tools feature in Claude Managed Agents generally available? And once a long job is running, is my client stuck watching it?**

Async tools are in beta, and you use them with the beta header `managed-agents-2026-04-01`.

Your client is not limited to watching. While the agent's scripts and tool calls are open, it can do four kinds of things: send the agent a message, ask for a report on the work, end work early, or reconnect to the session after losing its connection. Ending work early has several forms: you can return an error for one custom tool call, ask the agent to end one script, or interrupt the agent. All of this assumes an existing session and a client that answers its tool calls.